**Has anything been done to help Claude Code's auto mode notice when an action would send a big chunk of my repo somewhere else?**

Yes. Auto mode relies on a classifier, the component that evaluates actions, and Claude Code 2.1.154 (May 28, 2026) improved that classifier's detection of data exfiltration, meaning data being moved out to somewhere it should not go. The release singled out bulk transfers of repository contents as the area of particular improvement, which is the case you are asking about. It was described as better detection, which is not a guarantee that every such transfer gets caught. Run `claude --version` to confirm you have 2.1.154 or later.